Exceptions, Data problems and "Checked, nothing wrong" close the Today panel of the morning-plant-pulse dashboard in Anthropic's Claude for Manufacturing plugin. Every exception shows its commitment impact, and each significant one gets a single traced reschedule move, drafted and never applied. Data problems is a numbered table with a count, limited to classes 1 to 5 and 8, giving two or three example rows per finding. Class 6 records come after the table under "Checked, nothing wrong", one line apiece, and are excluded from the count.